A language-practice app shows a "typing" indicator and hides it after two seconds of silence, which misfires whenever the reply slows down. The stream already marks its own boundaries, so the timer can go.

In a Claude Messages API stream, `message_start` contains the message metadata and fires once at the beginning. Its counterpart, `message_stop`, fires once at the end and signals that the message is complete. With the TypeScript SDK, where `stream` comes from `client.messages.stream({...})`:

```typescript
for await (const event of stream) {
  if (event.type === "message_start") console.log("typing...");
  if (event.type === "message_stop") console.log("done");
}
```

Since each fires a single time per message, the indicator turns on once and off once. Avoid using `content_block_stop` for this purpose: it marks the end of one content block, such as a piece of text or a tool call, and not of the whole message.